**Add Servers in the MCP Inspector**

**Add Servers**, found on the Servers screen of the MCP Inspector, can import MCP servers that were already configured elsewhere, so their settings do not have to be retyped. It directly parses the client configs of Claude Desktop, Cursor, Cline and VS Code. It also reads the `server.json` that a server has for the MCP Registry.